Library-managed account linking by email address is restricted in Sign in with Claude (beta), and so is an upsert on the address (a write that updates a matching row or inserts a new one). Neither is allowed unless it follows every rule of Step 5, the step that creates or links the user's account. Those rules include the exact email comparison: lowercase only A to Z, keep dots and anything after `+`, and require the whole addresses to be identical.